**Timing notifications from the call that causes them**

Suppose an MCP server has an `update_doc` tool, and each call should notify 50 subscribers of `docs://1`. To learn how long after a call begins its update arrives, the MCP Inspector has to tie every notification to one call, so it fires calls singly and requires a `--load-concurrency` of `1`. One resource update is expected per successful call. Giving `--load-subscribe` a tool or scenario in this way is called a triggered run:

```bash
mcp-inspector --cli https://example.com/mcp --method tools/call \
  --tool-name update_doc --tool-arg id=1 --load --load-requests 100 \
  --load-subscribe docs://1 --load-subscribers 50
```